`tls.key` is the key file that accompanies `tls.crt` when you issue the server certificate for an MCP tunnel in Claude Enterprise. Both files use PEM encoding. The key has no passphrase, and it is one of two kinds: RSA at 2,048 bits or larger, or ECDSA on a named curve, where the accepted curves are P-256, P-384, and P-521. These rules apply only to a server certificate that you issue.